**Since the Claude Code self-hosted runner checks out my repos, I figured it sets up the git author and credentials as well. Does it?**

Not by default. The runner handles repository checkouts, but git identity and credentials are left to you, because you control its image and process environment. There are two approaches to pick from.

Start the runner with `--configure-git` and it writes the identity and commit-signing config used by Anthropic-hosted sessions. The SSH commit signing needs Git 2.34 or later, and push credentials still have to come from your image.

Alternatively, ship git config in your image and set the identity and push credentials yourself. That suits a team wanting commits under its own bot identity. Self-hosted environments are in public beta on Team and Enterprise plans.